During a drill, an engineer at an online game studio switches off the encryption key that protects the Claude workspace generating character dialogue. Ten minutes later some requests are still succeeding, and he wonders whether the switch did anything.

This is expected with customer-managed encryption keys (CMEK) on Claude Platform, where the key sits in your own key management service. Disabling the key, or revoking Anthropic's access to it, can take up to 1 hour to apply, and requests in flight during that hour might still succeed. After that, requests fail. Within about an hour of the key being disabled, Anthropic can no longer decrypt the data it protects.

The drill should check for failures after the hour has passed. To end it, he re-enables the key, or restores Anthropic's access if that was what he removed.